# Choosing `ttlMs` and `cacheScope` for an MCP resource list

An author of a Model Context Protocol (MCP) server on version 2026-07-28 makes two caching decisions when answering `resources/list`, the request for the server's list of resources. The `ListResourcesResult` type requires both `ttlMs` (a number) and `cacheScope` (`"public"` or `"private"`), along with `resultType` and the `resources` array. Only `_meta` and `nextCursor` are optional among the named fields, and extra keys are allowed.

**How long may the list be kept?** The `ttlMs` value is a hint, in milliseconds, for how long the client MAY cache the response before fetching it again. It works like `max-age` in HTTP Cache-Control.

- Send 0 when the list should not be treated as fresh at all. The response SHOULD be considered stale immediately, and the client MAY re-fetch each time it needs the result.
- Send a positive number to give the list a lifetime. The client SHOULD treat the result as fresh for that many milliseconds, counted from when it received the response.

**Who may share the cached copy?** The `cacheScope` value mirrors HTTP's `Cache-Control: public` and `Cache-Control: private`.

- Choose `"public"` only when the response holds no user-specific data. Any client or intermediary, such as a shared gateway or caching proxy, MAY then cache it and serve it across authorization contexts.
- Choose `"private"` when the list contains user-specific data. The response MAY still be cached, but it can be reused only within the same authorization context. Caches MUST NOT be shared across contexts, so a different access token needs a different cache.

A server that wants ten minutes of per-context caching sends:

```json
{
  "resultType": "complete",
  "resources": [],
  "ttlMs": 600000,
  "cacheScope": "private"
}
```